With 200 as its status, or with no status at all, a mid-stream Claude API failure (an error event) gives Python code nothing useful to match by status. An `except` clause for 429 responses, `anthropic.RateLimitError`, lets it pass. So does the clause for the spend cap code, `anthropic.EnforcedSpendLimitReachedError`. In the latest Python SDK, the way to separate the causes is a comparison such as `e.type == "overloaded_error"`, using the same error types that HTTP errors have, inside a branch for `anthropic.APIStatusError`.